**`api_key_ids[]` is set to our key and the Claude usage report still looks too big for my service. Filter broken?**

More likely the key is shared. On the Usage and Cost Analytics API, `api_key_ids[]` limits a read to specific API keys and `workspace_ids[]` limits it to specific workspaces. Either one isolates a project only when that project already has a key or workspace to itself. When several projects send requests with one key, their traffic is blended under it, and filtering by that key returns all of it. The remedy is a setup change: give each project its own key or workspace as a prerequisite for measuring it. Claude Enterprise organizations can't split these reports by key or workspace at all.